Priya maintains a handful of internal tools that Claude calls through the Anthropic Python SDK. After each change she skims chat transcripts and guesses whether things got better. She wants a few numbers she can compare at a glance.

The Claude Cookbook notebook "Tool evaluation" (published September 10, 2025) produces them. It runs `claude-sonnet-4-6` as an agent on each task in an XML evaluation file, and its Evaluation Report opens with a Summary of four metrics:

- Accuracy, shown as correct over total plus a percentage
- Average Task Duration, in seconds
- Average Tool Calls per Task
- Total Tool Calls

Priya passes her file and her tool definitions to the notebook's `run_evaluation` function and prints the result:

```python
report = run_evaluation(eval_path="evaluation.xml", tools=tools)

print(report)
```

The four lines at the top of each report give her the before and after comparison.